**Confirming the connected TRES organization**

Knowing which organization a TRES Finance session is connected to comes ahead of any reading or changing of settings. The name is available from the `orgName` field under `admin`:

```graphql
query { admin { orgName } }
```

After running it, Claude is instructed to tell the user "You're connected to **{orgName}**." This instruction is the first ground rule, "Always Start by Identifying the Org", of the `tres-settings-management` skill in the TRES Finance plugin for Claude Code.